**Following a recording on a live interface**

Because the page on screen may differ from the one that was recorded, Anthropic's sample playback instructions direct Claude to the current state as well as the recording. Claude is told first to review all steps and screenshots, then to capture a screenshot of its own. Next it is to locate, in its current view, the element that the recording's blue click marker points to, and to perform the actions in the same order while adapting to differences. A significantly changed UI calls for judgment in finding equivalent elements. These five directions end the `<demonstration_context>` block in Anthropic's computer use best-practices article of May 13, 2026.